It is late on a Thursday, and Sam, a platform engineer, has two things waiting: a day's worth of local edits not yet committed, and a long Terraform plan not yet applied. No teammate is online to look at either.

Claude Code can be asked to review both beforehand. For the local edits, the Claude Code prompt library offers:

```text
review my uncommitted changes and flag anything that looks risky before I commit
```

The infrastructure review has an extra step. Sam pastes the Terraform plan output into the prompt first, then sends:

```text
here is my Terraform plan output. what is this going to do, and is anything here going to cause problems?
```

The first prompt asks for risks in the uncommitted work. The second asks two things about the pasted plan: what it will do, and whether anything in it will cause problems.